Before her team ships a server that shares a project folder of text and images with AI clients, Ingrid reviews the code. She sees that requested addresses are passed straight to the disk, and she wants to know which protections are not negotiable.

The Model Context Protocol (MCP) specification, version 2026-07-28, sets three mandatory security requirements for resources, the data that servers share under unique URIs. Servers MUST validate all resource URIs. Binary data MUST be properly encoded. Servers MUST sanitize file paths to prevent directory traversal attacks when serving `file://` resources.

Ingrid asks for a validation step on every incoming URI and for path sanitizing before any file is opened. She also confirms that images go out as binary content, base64-encoded in the `blob` field:

```json
{
  "uri": "file:///example.png",
  "mimeType": "image/png",
  "blob": "base64-encoded-data"
}
```